# Worked example: a flight search schema in Ruby

Suppose a travel application needs one structure for a flight search. The Anthropic Ruby SDK expresses such a structure as an input schema, a subclass of `Anthropic::BaseModel` that can serve a tool or a structured output.

Begin with the smaller objects, because a model can use another `Anthropic::BaseModel` subclass as a field type:

```ruby
class Airport < Anthropic::BaseModel
  required :code, String, min_length: 3
  required :name, String
end

class Passenger < Anthropic::BaseModel
  required :name, String
  required :age, Integer, doc: "Age in years"
end
```

Then assemble the search:

```ruby
class FlightSearch < Anthropic::BaseModel
  required :origin, Anthropic::UnionOf[String, Airport]
  required :destination, Airport
  required :cabin, Anthropic::EnumOf[:economy, :premium, :business, :first]
  required :passengers, Anthropic::ArrayOf[Passenger, nil?: true]
  required :max_price, Float
  optional :flexible_dates, Anthropic::Boolean
end
```

`destination` is a nested object of type `Airport`. `origin` is looser: the union accepts either a string such as "JFK" or an `Airport` object. A union that includes `NilClass`, such as `Anthropic::UnionOf[String, NilClass]`, would yield a nilable type.

`cabin` can take only one of the four listed values. `passengers` is an array, and since `Anthropic::ArrayOf` works with any supported type, it can hold nested models as well as basic values, as in `Anthropic::ArrayOf[Float]`. The same line shows `nil?: true`, the flag that allows `nil`, written inside the brackets. `HashOf[...]` accepts the flag in the same position.

The remaining fields cover the basic types. `code` and `name` are `String` text, with `min_length: 3` validating the code. `age` is a whole number (`Integer`), `max_price` is a decimal number (`Float`), and `flexible_dates` is true or false (`Anthropic::Boolean`).